**The wait tool under forced tool use**

The wait tool, declared in `tools` for async tools on the Claude Messages API, is what Claude calls when it has nothing else to do or say until a result arrives. For forced tool use it is treated like any other tool in the request. A `tool_choice` of `any` can end up selecting it, and a `tool_choice` of `tool` can name it explicitly. Forcing is supported with async tools only where the model and the thinking setting allow forced tool use.